**I'm new to Telegram and honestly can't tell whether my message should go out to the channel or get posted in the group. Can the Telegram Posts Skills - Automations.app plugin help me decide before I write anything?**

It can, through the skill called telegram-channel-group-post-brief. That skill plans a Telegram message brief, or revises one you already have. Part of the planning is the choice you describe: a channel broadcast versus a group discussion. The brief also settles on one audience, a purpose and a message format, and it picks an appropriate action for the people who see the message, either a participation action or a reading action. The plugin is listed on the Claude marketplace.